Kept turns, in keep-tail compaction on the Claude API (beta), are the recent messages left out of the compaction request and resent after the summary. They go back exactly as they appear in the application's history. That includes any thinking blocks in the `assistant` messages: those blocks remain in place in the kept turns and are not stripped out before sending.